**Self-test: five questions on prompting current Claude models**

These questions apply to current Claude models, including Claude 4.6 and later models and Claude Haiku 4.5. Cover each answer before reading it.

**1. An app reads Claude's replies aloud. Is "NEVER use ellipses" the best instruction?**
No. The bare rule is less effective than a version with its reason: "Your response will be read aloud by a text-to-speech engine, so never use ellipses since the text-to-speech engine will not know how to pronounce them."

**2. How many examples should a few-shot prompt (a prompt that shows sample outputs) contain?**
It should contain 3–5 for best results. A developer with only a starting set can ask Claude to generate more based on it, or to assess the set for relevance and diversity.

**3. What do "relevant" and "diverse" mean for those examples?**
A relevant example closely mirrors the actual use case. A diverse set covers edge cases and differs enough from item to item that Claude doesn't pick up patterns nobody intended.

**4. Is a one-sentence role worth adding, and where does it go?**
Yes, even one sentence makes a difference. The role goes in the system prompt, where it focuses Claude's behavior and tone for the use case. "You are a helpful coding assistant specializing in Python." is a complete example.

**5. A prompt carries several documents totaling 20k+ tokens. What can be gained by moving the query below them?**
Response quality can improve by up to 30 percent in tests when the query is at the end. The benefit shows especially with complex, multidocument inputs.